Restaurant managers talk to a staffing assistant while it builds next month's rota, a job of several minutes. The vendor standardizes on Claude Sonnet 5.6 and asks where it can deploy without losing that behavior.

The behavior comes from async tools on the Messages API: the app declares the wait tool in `tools`, marks the slow call's first `tool_result` block with `status: "running"`, and sends the rota later. Claude Sonnet 5.6 supports the feature on:

- the Claude API
- Claude Models on Google Cloud, Anthropic managed and Google managed
- Microsoft Foundry, hosted on Anthropic and hosted on Azure
- Claude Platform on AWS
- Amazon Bedrock (bedrock-runtime), through InvokeModel only (not Converse) and not in AWS GovCloud

One platform is missing: Amazon Bedrock, whose list omits this model. It does list Claude Sonnet 5.5 and Claude Sonnet 5.